The Claude Sonnet 5.5 system card is an Anthropic document that records two things about the model: its safety evaluations and its deployment decisions. It is hosted on anthropic.com rather than on platform.claude.com, at https://www.anthropic.com/document/claude-sonnet-5-5-system-card. The card covers Claude Sonnet 5.5 specifically, the model released on September 28, 2026 with the Claude API ID `claude-sonnet-5-5`.